**Session lifecycle callbacks of `IZoomVideoSDKDelegate`**

`onSessionJoin()`, `onSessionLeave`, `onError`, `onSessionNeedPassword` and `onSessionPasswordWrong` make up the session lifecycle group of `IZoomVideoSDKDelegate` in the Zoom Video SDK for Windows. `onSessionLeave` has two overloads, one without arguments and one carrying a leave reason. `onError` delivers an error code and an integer detail code. The two password callbacks each receive an `IZoomVideoSDKPasswordHandler*`.

```cpp
void onSessionJoin() override {}
void onSessionLeave() override {}
void onSessionLeave(ZoomVideoSDKSessionLeaveReason reason) override {}
void onError(ZoomVideoSDKErrors errorCode, int detailErrorCode) override {}
void onSessionNeedPassword(IZoomVideoSDKPasswordHandler* handler) override {}
void onSessionPasswordWrong(IZoomVideoSDKPasswordHandler* handler) override {}
```